**Reading and changing plugin marketplaces**

An organization's plugin marketplaces can be listed, read and changed with the Anthropic Python SDK, which has no method for creating or deleting one. GET /v1/organizations/plugin_marketplaces gives a `SyncPageCursor[BetaPluginMarketplace]`. A single marketplace at /v1/organizations/plugin_marketplaces/{marketplace_id} is read with GET or changed with POST, and either request gives a `BetaPluginMarketplace`. Its ID argument is named `marketplace_id`. These beta operations are `list`, `retrieve` and `update` on `client.beta.organization.plugin_marketplaces`.

```python
# client: an SDK client; each dict: request parameters
current = client.beta.organization.plugin_marketplaces.retrieve(marketplace_id, **get_params)
changed = client.beta.organization.plugin_marketplaces.update(marketplace_id, **update_params)
```